IP address filtering is one way to write firewall rules for the Claude Enterprise MCP tunnel stack. For the stack's connections to Anthropic, allow outbound TCP 443 to the ranges that Anthropic's IP addresses page lists as inbound. Your rule is an outbound one even though the ranges carry the label "inbound" on that page.